**A deploy command that adapts to what it finds**

Before deploying, a Claude Code slash command can check the current branch, the git status and the test results, then choose its path from them. One example does so with three inline Bash calls:

```markdown
!`git branch --show-current`
!`git status --short`
!`npm test`
```

It sets `argument-hint: [environment]` and `allowed-tools: Bash(git:*), Bash(npm:*), Read`, and finishes with the prompt "Ready to deploy? (yes/no)". This "Smart deployment workflow" command illustrates the pattern that `advanced-workflows.md`, in Anthropic's plugin-dev command-development skill, calls conditional workflow branching.